To record what a STDIO-based Go Model Context Protocol (MCP) server is doing without breaking it, send the log lines to stderr or to a file, never to stdout. Any logging library that targets stderr or files meets that need. The simplest option is Go's `log.Println()`, whose default destination is already stderr. In practice, a line written as `fmt.Println("Processing request")` should become the following:

```go
log.Println("Processing request")
```